`api_key` is an optional, sensitive string argument of the Anthropic Terraform provider that takes an API key or an Admin API key. It can also be set with the `ANTHROPIC_API_KEY` environment variable, or with `ANTHROPIC_AWS_API_KEY` when `platform` is `aws`. It isn't available when `platform` is `google_cloud` or `bedrock`, and it conflicts with `auth_token` and `profile`.